A cloud architect learns that the provider behind her LLM gateway, the proxy that Claude Code sends requests to, refuses the setting for effort level. She is scoping a gateway filter to strip it.

The filter may be unnecessary. When the upstream rejects `output_config.effort` or its `anthropic-beta` value, Claude Code resends the request once without them, and later requests for the same model omit them until Claude Code exits. Her gateway needs no change if it forwards the upstream's `400` unmodified and the message does one of these:

- Names `output_config.effort` alongside `Extra inputs are not permitted`
- Says the model doesn't support the effort parameter
- Starts with `Unexpected value(s)` and lists `effort-2025-11-24` for the `anthropic-beta` header, which requires v2.1.310 or later

Developers whose `ANTHROPIC_BETAS` variable lists that value keep getting the `400` and need to remove the entry.